The Compliance API can be on for one linked Claude Console organization with Enterprise Frontier Safeguards while it is off for the parent organization. Keys made in the linked organization before the API turned on for it alone can reach all organizations beneath the parent, so requests that use them fail with status 400, type `invalid_request_error`, and this message:

```text
The Compliance API is on for this organization and off for its parent organization, and this key is not restricted to this organization. Create a new key restricted to this organization.
```

The value in `error.details.error_code` is `api_key_not_restricted_to_organization`.